**Q: I just installed the iMessage plugin for Claude Code. Am I right that I can text myself straight away, but a friend's messages won't reach the assistant until I do something?**

Yes, that is how the defaults work. Self-chat, meaning a conversation with yourself in Messages on any device signed into your Apple ID, bypasses the plugin's access gate with no setup. Everyone else falls under the default policy, `allowlist`, so nothing from your friend passes until you add their handle, which is their phone number or Apple ID email:

```
/imessage:access allow <address>
```

A concrete example is `/imessage:access allow friend@icloud.com`.